**What's the common thread running through the trends in Anthropic's 2026 Agentic Coding Trends Report?**

The report identifies eight trends that it expects to define agentic coding in 2026, and it says they all converge on one theme. Software development is shifting from an activity centered on writing code to an activity grounded in orchestrating agents that write code. Anthropic attaches a condition to that shift: it happens while people maintain the human judgment, oversight and collaboration that ensure quality outcomes. In the report's view, the center of the work moves toward directing the agents, and humans remain the ones who judge and oversee what those agents produce.